A thriller novelist's drafting tool has a retry loop in Go: when Claude Fable 5.2 declines a scene, the code rebuilds the request and sends it to a second model. The developer would like to delete the loop.

Server-side refusal fallbacks, a beta feature, replace it. They are opt-in, and once configured a policy decline is re-served by the fallback model inside the same call. The Go SDK needs the beta client, the `Fallbacks` field and the beta flag:

```go
resp, err := client.Beta.Messages.New(ctx, anthropic.BetaMessageNewParams{
    Model:     "claude-fable-5-2",
    MaxTokens: 16000,
    Betas:     []anthropic.AnthropicBeta{anthropic.AnthropicBetaServerSideFallback2026_07_01},
    Fallbacks: anthropic.BetaFallbacksParamUnion{
        OfBetaFallbackArray: []anthropic.BetaFallbackParam{{Model: anthropic.ModelClaudeOpus4_8}},
    },
    Messages: []anthropic.BetaMessageParam{ /* ... */ },
})
```

The fallback model here is Claude Opus 4.8. This setup is documented only for the Claude API and Claude Models on Google Cloud (Anthropic managed). On any other platform, the tool would use the client-side `betafallback.BetaRefusalFallbackMiddleware` instead.